**Batch processing and async tools**

Batch processing on Claude Platform doesn't support async tools. Inside a batch, a Messages API request that has the wait tool, or that has the `status` field on a `tool_result` block, ends with an `errored` result. It doesn't produce the 400 error that async tool problems normally return. The fix is to send such a request outside a batch.